**Q: So the Claude for Nonprofits fundraising skills write the thing and I just send it?**

No, you review it first. In Claude Cowork, you describe the task and share your organization's documents. Claude prepares a draft, cites the sources it used, and tells you what is missing. Reviewing that draft before you use it is your part of the process. For a grant report, as one example, you would share the funder's form, your award letter, your outcomes and your spending by budget line, then check the draft's figures against your program and financial records before submitting.